`usage_limit` is a field that version 0.3.348 of the Claude Agent SDK for TypeScript added to `SDKAPIRetryMessage`. It contains `rate_limit_type` and `resets_at`. The field is sent while unattended retry mode, the mode tied to `CLAUDE_CODE_RETRY_WATCHDOG`, waits for a usage limit to reset, so an app can read it to report on that wait.